Lucía runs a small tutoring service whose agent uses nothing from S3. She notices that posting a student's question sometimes takes a while and now and then returns a failure, and she wants to know whether that is expected.

It can be. In a Claude Managed Agents session on Amazon Bedrock with no S3 resource and no S3 skills folder, the Send Events request can wait for the session's sandbox, and it can fail if the sandbox does not start:

```
POST /anthropic/v1/sessions/{session_id}/events
```

Lucía's code should allow for the wait and handle a failed request. Sessions with an `s3_mount` or `s3_object` resource behave differently: there the request does not wait, still succeeds if the sandbox does not start, and `session.error` events report problems such as a failed mount or copy.